Cross-model testing of Agent Skills means running a Skill's evaluations on each Claude model family in use at the organization: Haiku, Sonnet, or Opus. Enterprises should make this a requirement, since Skill effectiveness varies by model. An organization that runs both Haiku and Opus, for example, tests a new Skill on both before approving it for production.